Impatient with waiting, Sofia told Claude Code to think less before answering. That helped with simple renames, but she worries about using it on a tangled concurrency bug, where she wants speed without giving up quality.

Claude Code has two settings that affect response speed, and they work differently. A lower effort level, which Sofia chose, cuts thinking time. Responses come sooner, with potentially lower quality on complex tasks. Fast mode, toggled with `/fast` on supported models such as Opus 5.5 and Fable 5.2, keeps the same model quality and lowers latency in exchange for higher cost.

For the concurrency bug, fast mode matches what she wants: she pays more per token and keeps the quality. For straightforward tasks like the renames, she can combine the two, using fast mode with a lower effort level for maximum speed.